Marisol runs a landscaping company and wants her job-tracking software to feed her morning brief. She has no idea how such a link gets made, or which way is safest.

The build-connector skill in Anthropic's Small Business plugin (GitHub repository anthropics/knowledge-work-plugins) gives Claude four build paths for connecting a tool, in order of preference:

1. An existing Claude connector or MCP server.
2. A Zapier connection.
3. A scheduled export, in which the system emails or drops a file on a schedule.
4. A screen-level workaround, used when everything else failed and the need is real.

The guidance is to "prefer the boring one." An owner like Marisol cannot debug a clever integration that fails months later, so a later path applies only when the earlier ones are unavailable.